**Q: My sidebar at claude.ai/code is full of finished sessions. Can I hide them and still get them back later?**

Archive them. Archiving a Claude Code cloud session takes it off the sidebar's session list, and you can reverse it. Hover over the session in the sidebar, open the **⋯** menu, and choose **Archive**. Later, you'll find everything you archived at https://claude.ai/code/sessions?surface=archived. To restore one, hover over it in that list, open its **⋯** menu, and choose **Unarchive**; it then reappears in the sidebar's session list. Deleting is different, because a deleted session disappears from claude.ai/code and that action can't be undone.